An AI security server that receives conversation transcripts needs a way to confirm that they really come from Anthropic. A signature following the Standard Webhooks specification provides it, and signing applies once the Claude Enterprise organization has generated its signing secret. The signed requests are the HTTPS `POST` calls of Inference hooks, which Anthropic sends to the organization's configured endpoint with the transcript in the body so the server can allow or deny.